**Q: What happens in /hiring-review if our legal research tool comes back nearly empty?**

The hiring-review skill in Anthropic's claude-for-legal employment-legal plugin has a rule for this called "No silent supplement." When the configured legal research tool returns few or no results, Claude is told to report what was found and stop. It must not fill the gap from web search or model knowledge without asking.

Claude states how many results the tool returned, says coverage appears thin, and offers four options:

1. broaden the search query
2. try a different research tool
3. search the web, with results tagged `[web search — verify]` and checked against a primary source before anyone relies on them
4. flag as unverified and stop

A lawyer decides whether to accept lower-confidence sources.